Before parsing a tool call's JSON into a Java class, the application must know which class applies. Claude's tool calls carry the tool's name, and with the Anthropic Java SDK that name defaults to the snake-case version of the class's simple name; a class annotated with `@JsonTypeName` has the annotation's value instead. For an unannotated `GetWeather`, the string to match is `"get_weather"`, and the beta `BetaToolUseBlock` exposes the incoming name through `toolUseBlock.name()`.

```java
if ("get_weather".equals(toolUseBlock.name())) {
    GetWeather tool = toolUseBlock.input(GetWeather.class);
}
```